# Design note: blocking, expiring, and deleting Claude Code artifacts

Artifacts are web pages that Claude Code publishes from a session to claude.ai. Their content is kept on Anthropic-operated infrastructure, so an organization manages it through claude.ai settings and, on Enterprise plans, the Compliance API. Three mechanisms can end access to a page, and they differ in scope and effect.

## Blocking public access (Team and Enterprise)

**External sharing**, under **Organization settings > Artifacts**, is the setting that lets members publish artifacts to links anyone can view without signing in. When an Owner switches it back off, existing public links stop granting access. The audience recorded on each artifact is left as it was, and the links work again if the setting is re-enabled. This makes it a reversible pause.

## Expiring by age (Enterprise)

A retention policy sets how long artifacts last before they are deleted automatically. It is configured in **Organization settings > Data and privacy**. Artifacts that are still private to their author and artifacts that have been shared each get their own period, so an organization can clear unshared drafts on one schedule and keep shared dashboards on another.

## Deleting one artifact (Enterprise)

The Compliance API's artifact endpoints can delete an individual artifact. They can also list the organization's artifacts and download a version's content, so an administrator can find a page, save a copy, and then remove it.

## Matching mechanism to intent

| Intent | Mechanism | Deletes content? |
| :- | :- | :- |
| Close public links for now | Turn off **External sharing** | No |
| Clear out aging pages | Retention periods | Yes, automatically |
| Remove a specific page | Compliance API artifact endpoints | Yes, on request |